An infrastructure engineer at a media company has her team's own AWS resource identifiers for calling Claude models. She pasted one into the security scan's model setting, and the scan would not accept it.

Those identifiers are the ARNs of Amazon Bedrock application inference profiles, and the Claude Security plugin's GitHub Action refuses an ARN given in `model` alone. The working arrangement has three parts:

1. Each profile's ARN goes into the policy of the IAM role that the job assumes.
2. Each ARN also goes into its model's input line, `default_sonnet_model` or `default_opus_model`.
3. The `model` input is set to an alias: `model: opus`.

On a cloud provider, the action accepts in `model` an alias whose full name `default_opus_model` or `default_sonnet_model` gives. Here, the alias `opus` takes its full name from `default_opus_model`.